Someone halfway through a course on anthropic.skilljar.com doesn't have to begin from zero. Completing it on that old Anthropic site at least two days ahead of its early December closure makes it appear as completed in Claude Academy, and this holds even for people who imported their history earlier. The other choice is restarting the course in Claude Academy, because mid-course progress isn't part of the import.